A data analyst wrote a small tool that runs on his own laptop and lets an AI application query a weather service with his personal key. The tool is a Model Context Protocol (MCP) server that uses the stdio transport. He has spent an evening trying to work out where a browser login and redirect would fit.

They don't belong there. MCP's OAuth authorization flow is meant for HTTP-based transports. An MCP server on the stdio transport should retrieve its credentials from the environment instead, so the analyst can put his key in the server's environment and have the server read it from there. Because stdio servers run locally, they can also use credentials from libraries embedded in the server.

If he later offers the same server over HTTP, the OAuth 2.1 flow becomes the applicable approach, although authorization remains optional for MCP servers.